**Q: What counts as "fluff" in a proposed prompt edit, and when does it get removed?**

For eval hill-climbing on a Claude app, three kinds of text qualify: platitudes, restatements of what the model does by default, and advice with no operational content. "Be careful" and "think step by step" are typical examples.

Removal happens in a de-fluff pass, a read-through of the proposed change that cuts such text before the edit is applied to your files. `/claude-api hillclimb` calls for this pass in every round, with no exemption for later rounds or small edits. Filler does not arrive all at once. It builds up one reasonable-sounding sentence at a time, so a single cleanup would miss whatever subsequent rounds add.